# Choosing a marketplace source type in Claude Code

Every entry in the Claude Code setting `extraKnownMarketplaces`, which registers plugin marketplaces by name, contains a `source` object. Six types exist, and the right one follows from where the marketplace is kept.

| Where the marketplace is | Type | Fields |
| :- | :- | :- |
| A GitHub repository | `github` | `repo` |
| A git repository | `git` | `url` |
| A `marketplace.json` file at a direct URL | `url` | `url`, optional `headers` and `headersHelper` |
| A `marketplace.json` file on disk | `file` | `path` |
| A local filesystem path | `directory` | `path` |
| The settings file itself | `settings` | `name`, `plugins` |

**Your team hosts code outside GitHub.** Pick `git`. It accepts any git hosting service, so a self-hosted GitLab or Bitbucket server qualifies.

**You are still developing the marketplace, or your organization copies it onto each machine.** Pick `directory`, which is intended for those two cases.

**The `marketplace.json` file sits behind authentication.** Pick `url` and add `headers`. When a header value expires too quickly to be written into `headers`, set `headersHelper` to a command that prints the headers. That field needs Claude Code v2.1.238 or later.

**You have no repository to host a marketplace in.** Pick `settings` and declare the marketplace inline. Three rules apply. The `name` inside the source must match the key the marketplace is registered under. The listed plugins must point at external sources such as GitHub or npm. Each plugin must also be turned on separately in the `enabledPlugins` setting.

Note that `git` and `url` both use a field called `url`: the first points to a repository, the second directly to a `marketplace.json` file.